**What changed with the Claude in Chrome side panel in August 2026?**

On August 12, 2026, Anthropic announced that the side panel of Claude in Chrome, its browser extension, is now a Claude Cowork session. Claude Cowork is what people use in the Claude desktop, web, and mobile apps for longer, multi-step work, and the side panel runs that same session. Opening the panel in Chrome therefore gives you the Cowork session you would use elsewhere. Anthropic titled the announcement "The Claude in Chrome side panel is now Claude Cowork" and summarized it as giving Claude a task in your browser, working across tabs, and continuing the conversation in the desktop, mobile, and web apps.